**Q: Our agents on self-hosted Claude Managed Agents hand a lot of work to subagents. If I meter by agent, whose ID do the subagent calls carry?**

They carry the ID of the session's agent. The `agent_id` source for `inference.headers` gives that ID even when a subagent makes the model call, so subagent usage counts toward the session's agent.

```yaml
inference:
  headers:
    x-agent: { from: agent_id }
    x-call: { from: request_id }
    x-session: { from: session_id }
    x-environment: { from: environment_id }
```

You choose the header names, and the server adds the headers to every model call. The other three sources above give the ID of the model call (`request_id`), the session (`session_id`), and the session's environment (`environment_id`). Set the map in the YAML settings file, since it has no environment variable.